One kind of organization can skip the project opt-in to the beta Enterprise Frontier Safeguards and still use the Cyber Verification Program on Claude Models on Google Cloud (Google managed). It's an organization that Anthropic has authorized to use Claude Mythos or Claude Fable models under Legacy ZDR, where the authorization covers the program. Anthropic calls this a data retention exemption, and the account team can confirm whether yours covers the program.